**Connectors and cloud storage from the Claude Science app**

Connector sign-ins, custom connectors and cloud storage connections made in the standalone Claude Science app are not transferred automatically when work is added to Claude. Each one has to be set up again in Claude, where Claude supports it. On Team and Enterprise plans the job is usually divided: an Owner adds the custom connector, and members then connect to it using their own accounts.